Porting a Claude in Microsoft Foundry integration from Python to TypeScript changes what gets installed. The Python version relied on the main SDK, plus the Azure Identity library if it authenticated with Microsoft Entra ID:

```bash
pip install -U "anthropic"
pip install azure-identity
```

The TypeScript version takes `@azure/identity` for Entra ID, and its Anthropic dependency is a package built for Foundry, `@anthropic-ai/foundry-sdk`:

```bash
npm install @anthropic-ai/foundry-sdk
npm install @azure/identity
```